"Your AI data analyst, from question to trusted insights" is the tagline of a plugin in the Claude marketplace. The line casts the product as an AI analyst that takes a user from a data question to insights the user can trust. The plugin carrying it is ThoughtSpot Spotter, whose maker is ThoughtSpot, and the address of its marketplace page is claude.com/marketplace/plugins/thoughtspot-spotter.